**If thinking blocks can't take a breakpoint, are they never cached?**

*I read that `cache_control` isn't allowed on Claude's thinking blocks, so I assumed they always go through uncached in my tool loop.*

Only the first half is right. You cannot mark a thinking block explicitly with `cache_control`. Thinking blocks still get cached as part of the request content when you make subsequent Claude API calls that contain tool results. The common case is tool use: Claude returns a thinking block and a `tool_use` block, and you pass both back along with the tool result to continue the conversation. This caching behavior occurs even without explicit `cache_control` markers. Note that thinking blocks read from the cache count as input tokens in your usage metrics.